Nobody at an orchard's harvest-planning startup wants to click through a web form each time a new cluster comes up. The developer asks whether the connection from Claude to their MCP server can be created during deployment, and where it would land.

With programmatic access, the Anthropic Helm chart for MCP tunnels on Claude Platform (research preview) does this when `tunnel.id` is empty. The setup component creates the tunnel in the workspace that the federation rule targets: the organization's default workspace, unless `api.wif.workspaceId` names another.

```yaml
api:
  wif:
    federationRuleId: "fdrl_..."
    organizationId: "00000000-0000-0000-0000-000000000000"
    # workspaceId: "wrkspc_..."

tunnel:
  id: ""
```

A non-default workspace also requires the rule's service account to be a member of it. After creation, the new tunnel's ID and domain are saved in the `mcp-tunnel` Secret.